**What the model is asked to record when history is compacted**

When an agent's raw history is about to be replaced, it needs enough written down to keep making progress in a future context where that history may not be accessible. The Claude API covers this with a built-in request: summarize the partial transcript, write down anything helpful such as the state, next steps and learnings, and put the result inside a `<summary></summary>` block. That request is the default compaction prompt. It applies unless the `instructions` parameter of `compact_20260112` is supplied, which replaces it entirely.